`display(HTML(...))` is how the Claude Cookbook "Multi-document agents" notebook (Python, LlamaIndex, published March 2, 2024) renders a query's answer in Jupyter. Both names are imported from `IPython.display`. An f-string places `response.response`, the final answer text returned by the top-level query engine, inside an HTML paragraph styled with `font-size:20px`. The notebook, which runs on Claude Opus 5.5, repeats the same line after each test query.

```python
from IPython.display import HTML, display

display(HTML(f'<p style="font-size:20px">{response.response}</p>'))
```